`404` is the status that `DELETE /v1/organizations/plugins/{plugin_id}/installation_settings/{target}` gives when the target holds no installation setting of its own. In the Claude Enterprise Plugins API this applies to a group with no setting on the organization-owned plugin. It applies equally to the `organization` target when the plugin already inherits its marketplace's default, since an inherited value is not a setting stored on the plugin. The same endpoint also answers `404` for a member-owned plugin, which has shares and no installation settings.